A small team runs a recipe assistant whose fixed instructions come to about 700 tokens. They wonder whether so short a prompt can be reused cheaply between requests on Claude Sonnet 5.6, or whether only very long documents qualify.

Prompt caching, which lets the Claude API resume from a stored prompt prefix, has a minimum cacheable prompt length for each model. On Claude Sonnet 5.6 the minimum is 512 tokens, so their 700 tokens are enough. The same 512-token threshold holds for Claude Fable 5.2, Claude Fable 5.1 and Claude Fable 5; Claude Mythos 5.2, Claude Mythos 5.1 and Claude Mythos 5; Claude Opus 5.6, Claude Opus 5.5 and Claude Opus 5; Claude Sonnet 5.5; and Claude Haiku 5.5. The team can put the instructions in a content block of the `system` array and mark that block with `cache_control`.